**The Tamberwick Home support desk, before and after**

Anthropic's GitHub repository `anthropics/single-agent-loop-kit` is a starter kit for moving a multi-agent system, meaning a router or orchestrator placed in front of specialist subagents, toward one agent loop that loads skills and tools on demand. It is a reference implementation that is not maintained and does not accept contributions. To give people something to practise on, it ships `examples/support-desk`, a small multi-agent system that actually runs. The example plays the support desk of a company called Tamberwick Home, and everything about that company is made up.

Two directories hold the same support agent in two shapes. In `app/` the system appears as it starts: one router and six subagents. Each subagent has its own prompt, its own tools and its own context. In `single_loop/` the agent has been rebuilt as a single loop. The example's README calls this "one end state".

The `app/` directory carries a warning. It is the "before" system, and its gaps were left in on purpose so that there is something to find during an audit. The README therefore says not to copy it as a starting point.

The data that the agent works with comes from `app/backend.py`. This backend lives in memory and is deterministic, so the orders, shipments and device logs are the same on every run. That stability suits the kit's method, which does not assume that a single loop always wins. Every change is scored on the same eval before and after, and a subagent goes away only when the numbers show that its replacement holds.